**Q: In the Agent SDK hosting cookbook's Kubernetes tier, the egress proxy just passes the agent's encrypted connection through untouched, correct?**

No, it handles TLS on both sides. The egress proxy in the Kubernetes tier of the Claude Agent SDK hosting cookbook (anthropics/claude-cookbooks) is the component through which agent pods reach Anthropic's API. It terminates the TLS connection coming from the agent pod, then re-encrypts the request and sends it to `api.anthropic.com`. The proxy has its own TLS certificate, which is why `openssl` appears among the tier's prerequisites: it is used to generate that certificate.